When you relaunch Claude Code with `--continue` or `--resume` and Claude's checklist of steps shows up already expanded, it is because you left it expanded earlier and the session still has tasks. The items themselves are also kept when the context is compacted, so Claude keeps its plan on bigger projects. Both behaviors belong to the task list, Claude's to-do checklist, in sessions equipped with the task-tracking tools.